**The three parts of a Receipts report**

A report from Receipts, the Claude Code plugin that summarizes a user's impact from their session transcripts, has three parts. "What you shipped" lists files and lines touched, the commits carrying that work and the PRs (pull requests) opened. "By project" gives sessions, active days and each project's share of usage. "Framing for a manager" explains how to present those figures without overclaiming.